Teams running a router or orchestrator in front of specialist subagents may want to move toward a single agent loop that pulls in skills and tools only when it needs them. Anthropic's starter kit for that migration lives on GitHub at anthropics/single-agent-loop-kit and is called the single agent loop kit. Its license is Apache-2.0. Anyone adopting it should know its status, stated as "Reference implementation. Not maintained and not accepting contributions."